By Wednesday, an engineering undergraduate's tidy schedule no longer matches reality. Her problem set ran long, she missed her workout, and she now has a free half hour with no idea which job should fill it.

Goony, a weekly planner plugin for Claude, handles both the slip and the question, according to its marketplace listing. When plans change, she reports it in the chat in ordinary words. The listing gives two examples, "I skipped the gym" and "the pset took an extra hour," where a pset is a problem set. Goony then re-plans the rest of the week, so she does not have to rearrange the remaining days herself.

For the free half hour, she asks "what should I do now?" The listing says Goony answers that question from the user's real calendar, so the reply reflects what she actually has scheduled.